**Reaching Claude through AWS Bedrock from TypeScript and JavaScript**

Anthropic publishes separate npm packages for two routes to the Claude API. The main Anthropic TypeScript SDK, `@anthropic-ai/sdk`, serves the direct Claude API at api.anthropic.com. The Anthropic SDK for AWS Bedrock, `@anthropic-ai/bedrock-sdk`, gives convenient access to the Claude API via AWS Bedrock. An application whose requests should travel through Bedrock installs the second package:

```sh
npm install @anthropic-ai/bedrock-sdk
```

The two libraries are closely related, because the Bedrock library extends the main SDK. For that reason the README of the main Anthropic TypeScript SDK is the place to look for fuller guidance on using the Bedrock library.

The Bedrock package has its own client class, the object through which a program sends requests. It is called `AnthropicBedrock` and is a named export:

```js
import { AnthropicBedrock } from '@anthropic-ai/bedrock-sdk';

const client = new AnthropicBedrock();
```

This constructor call passes no arguments, and that form rests on an assumption: AWS credentials have already been configured in a way that the AWS Node SDK recognises. Typically this means one of two arrangements. The first is a shared credentials file at `~/.aws/credentials`. The second is a pair of environment variables, `AWS_ACCESS_KEY_ID` and `AWS_SECRET_ACCESS_KEY`. With either in place, the code that builds the client contains no secrets of its own.